**Two 409 messages from the Compliance API project delete endpoint**

`DELETE /v1/compliance/apps/projects/{project_id}` returns one of two 409 Conflict messages, depending on the kind of project. A classic project, where `is_coordinated` is `false`, produces:

```text
The "claude_proj_01KGp4eZNug9ri4kE35RSppq" project cannot be deleted as it has chats attached to it. Delete or detach all chats, and try deleting the project again.
```

A project in the new projects experience produces:

```text
The "chan_01Hq7ZkXw3Tn5vB8mRc2LdPy" project was not deleted as it has sessions attached to it that this API cannot delete.
```

Both of these Claude Compliance API responses use the type `invalid_request_error`, so the message is what separates them.